# Measuring What Each Change Contributes to a Faster Claude API Workload

A measured latency search is a staged procedure for speeding up a Claude API workload when an eval (a scored set of tasks) covers it. The search compares configurations, meaning combinations of model, effort and thinking, adds other changes on top, and ends with two results: the fastest eligible setup that costs no more per task than today's, and the fastest one within an agreed cost limit. The current setup is called the baseline.

A result usually stacks several changes, and the stack's total gain does not show which of them earned it. The search answers that question by subtraction. Every kept change, with prompt caching treated like any other, is switched off once, in the same passes that run the result itself. A pass is one interleaved run of several configurations over the same tasks, with the baseline always included.

Sweep settings follow the same rule. If the result differs from the baseline in model, effort, thinking or fast mode, that difference counts as a kept change, and removing it means restoring the baseline's value.

The movement in seconds, quality and cost per task when one change alone is taken away is that change's **share**. Changes interact with each other, so the shares are not expected to sum to the full gain.

A change is dropped from the result when removing it makes no measurable difference to the thing it was meant to improve, because a setup with fewer changes is preferred.

These passes also test in the other direction. Each change that was left out of the combinations, and each that has not yet been run against the eval, is added once. One that helps joins the result, and the check is repeated a single time on the updated result.